**What does `bucket_width` actually do?**

*Copied a Claude usage report curl from a teammate. It ends in `bucket_width=1d` and I have no idea what changing that would do.*

That query parameter sets the fixed interval into which `/v1/organizations/usage_report/messages` aggregates your organization's usage. Three widths exist, each matched to a kind of job:

- `bucket_width=1m` gives one-minute intervals for minute-level analysis.
- `bucket_width=1h` gives hourly intervals, which reveal daily patterns.
- `bucket_width=1d` gives daily intervals for weekly or monthly reports.

Your teammate's command therefore returns usage day by day. Swap in `1h` to see how traffic moves over the course of a day. The endpoint belongs to the legacy Usage and Cost API, which serves Claude Console organizations through Admin API credentials. For a new integration, use the Usage and Cost Analytics API (beta).